Claude's NPI Registry connector can check a US healthcare provider's credentials, specialty and practice location before onboarding, contracting or referral. A sample prompt is "Validate NPI 1043248818 and show me their credentials and specialty", where NPI means National Provider Identifier. The connector can also check US clinical trial investigators by name and state. Its records do not prove licensure, so whether a license is active must still be confirmed with the state licensing board.